**Version 1.0.0 of the Anthropic TypeScript Foundry SDK**

Version 1.0.0 of the Anthropic Foundry SDK for TypeScript, released on 2026-10-21, added support for the new API version `2026-10-21`. The changelog listed this item twice: once as a feature and once under its breaking changes warning. The API version identifier matches the release date. Version 1.0.0 followed 0.6.0, which had been released on 2026-10-14.